**Code review: a category schema for structured outputs on Claude Sonnet 5.5**

The change under review adds this JSON schema for structured outputs, the feature that constrains Claude's response to a schema. The target is Claude Sonnet 5.5, which belongs with Claude Mythos Preview and the other models numbered 5.5 or lower.

```json
{
  "type": "object",
  "properties": {
    "label": { "type": "string", "nullable": true },
    "kind": { "type": "string", "enum": ["Home Goods", "Home goods"] },
    "parent": { "$ref": "#" }
  },
  "required": ["label", "kind"],
  "additionalProperties": false
}
```

**Comment on `label`.** `nullable` comes from OpenAPI and isn't a JSON Schema keyword. Claude 5.5 and earlier models let most nonstandard keywords through, so acceptance today proves little. Later models answer with an error. Please write `"type": ["string", "null"]`, and note that the type array counts as one of the 16 union-type parameters (those using `anyOf` or a type array) that a request can carry across its strict schemas.

**Comment on `kind`.** The two members differ only in the case of one letter. Claude 5.5 and earlier models don't guarantee capitalization for string `enum` or `const` values, so the reader can't be sure which member was meant. Rename one or merge them, and have the parsing code ignore case when it compares.

**Comment on `parent`.** `"$ref": "#"` points at the root schema, and here it sits outside `$defs` and `definitions`. The API accepts the request on these models, but Claude can't nest a value at that spot. The output holds an empty or invalid value and no error is raised, so a test that only checks for a successful call would pass. If the application needs just the parent's name, a plain string property avoids the root reference.